**Q: Sanity check on sizing: our prompts run around 150k tokens of English today and may approach 1M later. Is the default span capacity enough?**

For today, it should be. With Full content OpenTelemetry tracing, where spans include prompts and responses, each span from the Claude API or Anthropic SDK holds up to 0.75 MB of content by default. That fits a 200k-token context window of English text.

It won't cover the larger case, because a full 1M-token context window needs about 4 MB. Content over the limit gets shortened. If your observability platform accepts larger payloads, raise the limit or remove it to keep long prompts and responses whole. Many platforms and proxies limit requests to 1 MB, so check yours first.